**Looking, instructing, acting, scheduling: four skills compared**

Four skills in the AI Agents for GoHighLevel plugin, a MakeBox plugin in the Claude plugin marketplace, all concern the AI agents in GoHighLevel but answer different questions about them.

| Skill | Question it addresses | What it covers |
|---|---|---|
| `show-ai-agents` | Which agents exist, and are they answering? | Conversation AI chat and SMS bots, Voice AI phone agents, Agent Studio agents |
| `write-agent-instructions` | What is the agent told? | The prompt of an AI chat bot, SMS bot, phone agent or AI receptionist |
| `set-agent-actions` | What can the agent do? | Booking appointments, handing over to a person, transferring a call, starting a workflow, sending a text, automatic follow-ups |
| `set-agent-hours` | When may the agent answer or follow up? | Working hours, days off, the message outside hours, pauses after a person writes, the time zone |

Of the four, `show-ai-agents` is the descriptive one. It lists the agents and explains in plain words what each does and whether it answers customers now. The other three alter an agent's setup. With `write-agent-instructions`, a business's prompt can be written fresh, improved or changed. Similarly, `set-agent-actions` either adds an action or modifies one the agent already has.

Follow-ups appear under two skills. Giving an agent automatic follow-ups is an action and falls to `set-agent-actions`, whereas the times at which the agent may follow up are set through `set-agent-hours`.